Moving large Model Context Protocol (MCP) servers and clients off their bespoke implementations and onto standardized extensions is pursued through invitation: the developers and maintainers of those projects are asked for their feedback. This goal, named evangelizing standards, belongs to the MCP Progressive Disclosure Working Group, which explores how primitives (Tools, Resources, Prompts, Tasks) might be organized beyond flat lists.